`count_tokens` and `usage` are the Anthropic Python SDK's two sources of token numbers, and they apply at different moments. `client.messages.count_tokens(...)` is called before making a request. `usage` is a property of the response from `client.messages.create(...)` and shows the exact usage for that request, in a form such as `Usage(input_tokens=25, output_tokens=13)`.

```python
from anthropic import Anthropic

client = Anthropic()
messages = [{"role": "user", "content": "Hello, world"}]

before = client.messages.count_tokens(model="claude-opus-5-6", messages=messages)
print(before.input_tokens)

message = client.messages.create(
    max_tokens=1024, messages=messages, model="claude-opus-5-6"
)
print(message.usage)
```